An instructor at a coding bootcamp asks students to present their projects in a class held through a Zoom meeting on the school's site. One student plans to present from an Android phone and another from an older MacBook using Safari. The school's engineer needs to tell them in advance who will be able to show their screen.

According to the browser-support recommendations in the Zoom plugin for Claude, sending a screen share with the Zoom Meeting SDK for Web works in desktop browsers only, so the phone user needs a computer. For the Safari user, the answer depends on which of the SDK's two web views the site uses. In Client View, Safari users need macOS Sonoma and Safari 17+. In Component View, screen sharing works on earlier Safari versions, so the older MacBook may be fine if the site uses that view.